**Routes in a Claude Enterprise MCP tunnel (Docker Compose)**

A route maps a name to a server inside your network, and a Docker Compose tunnel stack for Claude Enterprise needs at least one. The name may contain lowercase letters, digits, and hyphens. The internal URL takes the form `scheme://host:port` and has no path. When the scheme is `https://`, the proxy settings must also include `include_system_cas` or a mounted `ca_file`. These two entries from `config/mcp-proxy.yaml` follow the rules:

```yaml
routes:
  docs: http://docs-mcp.example.corp:8080
  search: http://10.0.12.7:9000
```